**Q: I don't have a gap ID handy. Is there some other way to tell the regulatory-legal redraft skill which gap I mean?**

There are three accepted forms in the policy-redraft skill of Anthropic's anthropics/claude-for-legal repository. The first is a `GAP-ID`, whose entry Claude loads from the gap tracker file below, or from the matter-level equivalent:

```
~/.claude/plugins/config/claude-for-legal/regulatory-legal/gap-tracker.yaml
```

The second is a gap described in your message, from which Claude is to capture the requirement, the regulation and the affected policy. The third is a diff summary pasted from `/regulatory-legal:policy-diff` output. Without an ID, either of the last two works.